A QA engineer testing a study chatbot wants to check how it handles a second question without first making a live call to produce the opening exchange. She assumes that every assistant turn has to be real model output.

The Messages API has no such requirement. Earlier `assistant` messages don't have to come from Claude, so she can write one by hand in her Python test:

```python
message = anthropic.Anthropic().messages.create(
    model="claude-opus-5-6",
    max_tokens=1024,
    messages=[
        {"role": "user", "content": "Hello, Claude"},
        {"role": "assistant", "content": "Hello!"},
        {"role": "user", "content": "Can you describe LLMs to me?"},
    ],
)
```

Position matters. An `assistant` message placed last in `messages` is a special case called a prefill, which is text for Claude to continue. Claude 4.5 and earlier models accept a prefill unless retired on the platform in use, and all other models, including `claude-opus-5-6`, return a 400 error. Her test therefore ends on a `user` message.